An in-house counsel is about to forward a finished contract review spreadsheet to colleagues and notices text above the column headings. The `/tabular-review` skill in the corporate-legal plugin (GitHub repository anthropics/claude-for-legal) puts it there. The skill prepends the work-product header from the `## Outputs` section of the plugin config as a top row, and alongside it includes this distribution note:

> This review is derived from source documents that may be privileged, confidential, or both. It inherits the sources' privilege and confidentiality status — distribution beyond the privilege circle can waive privilege. Store with the matter's privileged files and make distribution decisions deliberately.

The note gives her the reason to decide who receives the file before she sends it.